The Teamtailor plugin's listing in the Claude marketplace gives five typical things to ask. Four retrieve information: "Which jobs are actively hiring right now?", "Show the hiring pipeline for the Backend Engineer role", "Summarize the candidates in the interview stage" and "Who applied this week?" The fifth makes changes: "Move Anna to the next stage and tag her as top-candidate".